**Building the escalation table on first use**

To produce an escalation table that reflects jurisdiction, Anthropic's Employment Counsel Plugin (`employment-legal`, in anthropics/claude-for-legal) needs three inputs: the list of states and countries where the company has employees, the company handbook, and three recent termination memos. What it learns is saved in a file that plugin updates leave intact, `~/.claude/plugins/config/claude-for-legal/employment-legal/CLAUDE.md`. The setup step that gathers these inputs is the cold-start interview, run as:

```
/employment-legal:cold-start-interview
```